Priya, a contractor building a meeting scheduler for a dental practice, sees her app fail when it tries to get permission from Zoom, and the response carries a four-digit number that she doesn't recognize. She has the partner-built Zoom plugin for Claude installed, from Anthropic's knowledge-work-plugins GitHub repository.

The plugin's OAuth skill, which covers Zoom's authorization flow, has a token troubleshooting page at `skills/oauth/troubleshooting/token-issues.md`. According to that page, common OAuth error codes run from 4700 to 4741, so Priya first checks whether her number falls in that range.

The page is short and doesn't explain individual codes. For details on a specific error, it sends readers to the complete error reference at `../references/oauth-errors.md`, which resolves to `skills/oauth/references/oauth-errors.md` inside the plugin. Priya opens that file and looks for her code.